**My computer use loop tags every `tool_result` block with `cache_control`. In a batch action they all collapse into one breakpoint anyway, so that's harmless, right?**

Only half right. Within a batch action of the Claude API's computer use or browser use toolset, a `cache_control` marker on any of the turn's member `tool_use` or `tool_result` blocks is accepted, and it takes effect at the end of that batch. So yes, several markers in one batch behave as a single prompt caching breakpoint.

The catch is the counting. A request is limited to four breakpoints, and every marker counts toward that limit even when it merges with others. Three markers in one batch use up three of the four while giving you one effective breakpoint. Change the loop so that it sets at most one marker in any turn.